**I'm running `bypassPermissions` with a short `allowed_tools` list. That list still limits what the agent can do, correct?**

It doesn't. In the Claude Agent SDK's `bypassPermissions` mode, Claude Code also approves most calls to tools that are missing from `allowed_tools`, shell commands and file edits among them. Leaving a tool off the allow list gives you no protection in this mode.

Blocking is done with `disallowed_tools` (`disallowedTools` in TypeScript), because a matching deny rule denies the call even under `bypassPermissions`:

```python
disallowed_tools=["Bash"]
```

That bare name removes the `Bash` tool definition from the request.